# Retry, reopen, or change course: reading errors in Claude Tag's Federated agent access dialogs

When a dialog on Claude Tag's **Federated agent access** page refuses to connect something, the wording tells you whether repeating the action can help.

**Try once more when the message names no cause.** This group includes:

- "Couldn't connect the gateway. Try again."
- "Couldn't add the gateway to the bundle."
- "Couldn't connect the role. Try again."
- "Couldn't connect the identity. Try again."
- "Couldn't register the authorization server. Try again."
- "Couldn't connect the authorization server. Try again."

The request failed for a reason the dialog doesn't state, and the reason is most often temporary. If the message is still there after another attempt, contact your Anthropic account team.

**Close and reopen the dialog when it couldn't check the address.** The **Connect an authorization server** dialog says "Couldn't check the addresses against your gateways and servers. Close this dialog and try again." The **Connect a gateway** dialog says "Couldn't check the address against your authorization servers. Close this dialog and try again." Each dialog loads your organization's existing connections to look for clashes before registering, and it won't register an address it couldn't check. If reopening doesn't clear the message, reload the page, and then contact your Anthropic account team.

**Apply the existing bundle when the server is already connected.** "This token endpoint is already connected. Manage it from the Authorization servers section." means that a server with this token endpoint is already in one of your organization's bundles. A server can be connected only once, and the dialog catches the duplicate before registering anything. To reach more channels, apply that server's bundle in more places.